A second on-demand compaction works on a history that already opens with a `compaction` block, the signed summary from this Claude API beta (header `compact-2026-09-04`). Send the history with `"compaction": {"type": "summarize"}` once more. The response holds a fresh block that covers the previous summary together with everything after it. Discard the older block, because later requests should carry only the newest one.